Ingrid opens the simulated-phone view in Claude Code Desktop to try her language-learning app, and no phone is showing. Her colleague, on a new Mac, opens the same view and sees a checklist.

Both are normal states of the iOS Simulator pane, the public beta on macOS that streams a simulated iPhone or iPad beside the conversation. When no device is showing yet, Ingrid clicks **Attach simulator**. If she wants a particular device, she clicks the arrow next to that button and picks one, and choosing a device that is shut down boots it. Her colleague's checklist means that Xcode or its simulators are missing. In that case the pane displays the setup steps instead and checks each one off as he completes it.